The `image` content block is how the Claude Cookbook recipe "Using Haiku as a sub-agent" (March 13, 2024) hands a PDF page to Claude Haiku 5.5 through the Claude API in Python. Its `source` object has three fields: `type` set to `"base64"`, `media_type` set to `"image/png"`, and `data` holding the base64-encoded PNG string for that page. The recipe builds one such block for each page.

```python
{
    "type": "image",
    "source": {
        "type": "base64",
        "media_type": "image/png",
        "data": base64_encoded_png,
    },
}
```